An encrypted ZIP file can go through an AI security server whose author expected all encrypted uploads to be stopped. In Claude Enterprise Inference hooks (beta file checks), that archive's file frame normally reports `not_applicable` as its Microsoft Purview label answer. Likewise, an encrypted PDF that opens without asking for a password normally reports `found`. Both sit outside a deny written for the answer meaning "can hold a label, but Anthropic couldn't read one", which appears in `sensitivity_labels.type` as `unreadable`.